**Fine-grained tool streaming and `eager_input_streaming`**

Fine-grained tool streaming is generally available on the five Claude platforms: the first-party Claude API, Claude Platform on AWS, Amazon Bedrock, Google Cloud Vertex AI and Microsoft Foundry. On Amazon Bedrock, the `eager_input_streaming` field is documented for all models. Older Bedrock deployments have nonetheless returned a 400 on it, namely Claude Opus 4.5 and 4.6, Claude Sonnet 4.0 and 4.5, and Claude Haiku 4.5.